The Code w/ Claude 2026 Tokyo agenda listed sessions on a Founder stage and a Builder stage, along with a workshop, "Tool, skill, or subagent? Decomposing an agent that outgrew its prompt," led by Karan Sampath of Anthropic. Demos and office hours ran all day. Attendees could drop by for a demo between sessions, but office hours required signing up in advance.